**`limit`, `order` and `order_by`: defaults and allowed values**

`limit` sets how many Claude Academy enrollments one Admin API page holds, from 1 to 1,000, and defaults to 20. `order_by` picks the sort field, either `created_at` (the default) or `updated_at`. `order` picks the direction, either `desc` (the default) or `asc`. None of the endpoint's parameters is required. This request asks for 100 enrollments per page, earliest enrollment first:

```
GET /v1/organizations/academy/enrollments?order_by=created_at&order=asc&limit=100
```